# Before and After Claude: DXC's Insurance Operations Compared

DXC Technology runs core systems for insurers and built its Assure orchestration platform on the Claude Platform. The table sets earlier conditions beside the results reported in Anthropic's customer case study.

| Area | Before | With Claude |
|---|---|---|
| Handling an incoming document | Items sent by email, fax, paper and phone needed manual rekeying or optical character recognition (OCR). | Claude classifies the document's type in under a second and pulls out policy, party, amount and date. |
| Human attention | Making sense of documents took at least 40 to 50% of expert time in claims operations. | Claude flags what a human needs to do, and adjusters focus judgment where it matters. |
| Claims intake backlog | Backlogs ran for days. | Backlogs run minutes or less for carriers on DXC's platforms. |
| A new regulatory rule | Embedding one historically took 12 to 18 months. | DXC embeds new rules in days. |

The earlier burden came partly from the state of the data. The insurance industry sits on four exabytes of it, and DXC executive Bill Pieroni put the usable share at less than 15%.

Document work in Assure belongs to a layer called document intelligence, which serves underwriting as well as claims. For underwriting it reads the submission, structures the risk and presents it to the underwriter on an exception basis.

Two further results fall outside the table. DXC needed eight hours to stand up a working version of a complex, regulated benefits calculation, and it was 80% right on the first pass. The case study also says that quicker settlement lowers claim severity.